Two students are installing Claude Code with apt on their Ubuntu machines. Both run `gpg --show-keys /etc/apt/keyrings/claude-code.asc` to verify the signing key, and both get an error in place of a fingerprint.

Yusuf sees `no valid OpenPGP data found`. That message, like `No such file or directory`, means the key download failed or returned the wrong content. He confirms his network can reach `downloads.claude.ai` and reruns the download command.

Mei sees `Permission denied`. Her system saved the key so that only root can read it. Since apt reads the key as a non-root user, `apt update` would fail with `is not signed` if she carried on. She makes the file readable by all users:

```bash
sudo chmod a+r /etc/apt/keyrings/claude-code.asc
```

After their fixes, both rerun the `gpg` command and expect only `31DDDE24DDFAB679F42D7BD2BAA929FF1A7ECACE`.